**What tres-rollup-rules does**

tres-rollup-rules, a skill in the TRES Finance plugin for Claude Code, analyzes the sub-transaction patterns of an organization in TRES Finance. It identifies groups of repetitive transactions and proposes data-driven rollup rules for them. Each rule consolidates the matching transactions into one aggregated entry per interval, and the interval is either daily or monthly. The stated aim is cleaner ERP integration. Besides proposing rules, the skill can list existing rollup rules and delete them.